**Decision guide: which Claude Platform reference page answers an operations question about Claude Fable 5.1?**

A team running Claude Fable 5.1 on the Claude API tends to raise three kinds of operational question: cost, naming and lifespan. Each has its own Claude Platform reference page.

**When the question is about cost**, open Pricing at https://platform.claude.com/docs/en/about-claude/pricing. It carries the complete price list for Claude models, along with batch discounts and prompt caching rates. Claude Fable 5.1 has base prices of $10 per million input tokens and $50 per million output tokens, and Batch API requests get 50% off. Its cache reads cost $0.25 per million tokens. Cache-read pricing differs from model to model, so check the list before applying that figure to any other model.

**When the question is about the string that selects a model**, open "Model IDs and versioning" at https://platform.claude.com/docs/en/about-claude/models/model-ids-and-versions. That page describes the workings of model IDs, aliases and pinned snapshots. It is the place to go when someone asks how an identifier such as `claude-fable-5-1` fits into Claude's versioning.

**When the question is about how long a model stays available**, open "Model deprecations" at https://platform.claude.com/docs/en/about-claude/model-deprecations. Every Claude model has its lifecycle status and retirement commitment recorded there. Claude Fable 5.1 has the status Active (legacy), with retirement not sooner than September 1, 2027.

A question that spans categories needs more than one page. Deciding whether to move from Claude Fable 5.1 to Claude Fable 5.2, the current Fable model, involves the Pricing page for rates and the Model deprecations page for timing.